**Support ticket walkthrough: refused requests that turned out to be a planned move**

This example ticket concerns an app that uses Linked billing, the Claude Platform OAuth feature that bills a customer's Claude organization for the app's requests. Claude Platform OAuth is a Beta Service, so its behavior can change and it might not suit production use.

**09:10.** Requests billed to one customer start failing with `403 user_profile_billing_not_authorized`. The engineer looks into the cause of the refusal and then checks whether the customer is still linked. The profile reads **Unlinked**.

**09:25.** Nobody on the team unlinked anyone. The customer did it from their Linked platforms page (platform.claude.com/keys/linked-platforms), which they can do at any moment. Anthropic sends the app no notice, so the refusal was the first signal.

**09:40.** The customer explains that they want a different Claude organization of theirs to pay. That move always takes an unlink followed by a new link, because the approval page offers only the currently linked organization until the unlink happens. The customer has already unlinked, so the team skips its own unlink.

**10:05.** A person with the Billing role in the other organization approves, using the same user profile and the same scope. An Admin could have approved as well. Refusals continue until the app exchanges that approval's code.

**10:07.** The app replaces the earlier `connection_id` with the new one and stores the new OAuth tokens, since it uses them. The profile reads **Linked**, now through the second organization.

**Notes for the customer.** The spend cap that the first organization had for this app didn't carry over. For a future move, the billing gap is shorter if the unlink waits until an Admin or Billing member of the destination organization is ready to approve.